**Should `model` be rewritten after a fallback and a pause?**

A client notices that the fallback model was writing when the turn paused, and it seems logical to name that model in the next request. Don't make that edit. The model that paused picks the turn up again regardless of whether it is the original or the fallback. For Claude API requests that use server-side fallback with the Resumable Messages beta, the resuming request repeats the same `model` and the same `fallbacks`.